A smoke test for a karaoke-venue booking bot should create an agent and immediately fetch it again. At present a person copies the ID from the first command's output and pastes it into the second, which rules out running the test unattended.

Two flags of Anthropic's `ant` CLI remove the manual step. `--transform id` picks the `id` field from the create response, and `-r` (`--raw-output`) prints a string result without quotes, the way `jq` does. Command substitution then stores the bare ID:

```sh
AGENT_ID=$(ant beta:agents create --name "My Agent" --model '{id: claude-sonnet-5-6}' \
  --transform id -r)
ant beta:agents retrieve --agent-id "$AGENT_ID"
```

Without `-r`, the quotation marks would be captured along with the ID. Agents belong to Claude Managed Agents, a beta, and the `beta:` prefix sends the right `anthropic-beta` header on both calls.